**When srt checks whether a glob-like path exists**

Anthropic Sandbox Runtime (srt) reads an entry containing `*`, `?`, `[` or `]` as a literal path as well as a pattern only if the part holding those characters exists on disk. It looks at what exists at the moment a command is wrapped with the sandbox; on Windows it looks at `initialize()` instead. A folder created afterwards therefore counts from the next command on, or on Windows from the next `initialize()` call.